A school principal wants a digest waiting on her phone's home screen each morning, and a note sent to her staff from it. In Claude for Android, where custom widgets are in beta on Pro, Max, and Ultra, Claude sets up a scheduled task in the chat for content like a morning digest. Each run counts toward her usage limits.

For the staff note, Claude is told not to send email or messages from a widget's task. It can save a Gmail draft or show the text on the widget.

When summer break comes, removing the widget from the home screen won't end the task, and neither will signing out or uninstalling the app. She deletes the task under Scheduled. Deleting the widget in the app usually does that too.